Owen administers cloud accounts at a media company that has had an Anthropic organization for a while. A new team is setting up Claude through a Google Cloud project, and he assumes it will land inside the organization he already manages.

Setup for Claude Models on Google Cloud (Anthropic managed) works differently. It creates a new Anthropic organization for the Google Cloud project, separate from any Anthropic organization the company already has. The new organization begins with one workspace, called the Default Workspace.

That workspace matters to every developer, because everyone who calls the service needs its ID. The ID starts with `wrkspc_` and looks like the placeholder `wrkspc_01AbCdEf23GhIj`. Owen should copy the ID of the new organization's Default Workspace at the end of setup and give it to the team.